A "user" message is the container for input text in a request to the Anthropic API. The server puts the text, for example "What is quantum computing?", inside a "user" message and then places that message in a list of messages, which is one of the essential fields of every request. Claude's output text comes back to the server in an "assistant" message.